**Where the written explanation of a sign-off goes**

Building a route planner for delivery vans, a developer marks a security control as Accepted risk in claude.ai. The page shows him a question, he types two sentences in reply, and he wants to know what becomes of that text.

He is making an attestation on the Security posture page in claude.ai, which records how his organization stands on a security control. The page can ask a question when someone attests. The written answer saved with the attestation is its comment.

Anthropic stores the comment as one of two parts of the control's latest attestation. The other part is the fields, which include the control, the value (here Accepted risk), the time, any end date, and the account of the person who attested.